A flat trace, where Claude calls don't fall under your application's spans, first raises the question of where the Anthropic SDK call was made. Move it inside one of your own OpenTelemetry spans and recheck how the tracer provider, which creates spans, is registered. A related problem in Go is a tool whose spans land outside the tool span. The fix there is to start each of them from the value that the tool runner hands to the tool, `ctx`.